# What a Zoom RTMS Bot Is

RTMS stands for Real-Time Media Streams, Zoom's mechanism for delivering a meeting's live media to an outside service. The partner-built Zoom plugin in Anthropic's GitHub repository anthropics/knowledge-work-plugins covers it in the plugin's rtms skill, which contains an example guide at `skills/rtms/examples/rtms-bot.md`. That guide explains how to build resilient bots that reach a meeting's audio, video, transcription, screen share and chat without joining as a visible participant.

The guide describes an RTMS bot as an invisible, read-only service. It receives media by subscribing to streams over WebSockets, and it never shows up in the meeting's participant list.

Two WebSocket connections carry the work, and they are opened in order. The signaling WebSocket comes first. Here the bot generates an HMAC-SHA256 signature, sends a handshake message and receives a session confirmation in return. The media WebSocket comes second. On it the bot subscribes to audio, video, transcription, share and chat, and it sends keep-alive pings.

Once subscribed, the bot processes media in these forms, according to the guide:

- **Audio** arrives as Opus/PCM streams, separated per speaker.
- **Video** arrives as H.264 encoded frames.
- **Transcription** arrives as real-time text that carries speaker labels.

A bot that only transcribes a meeting therefore sits outside the participant list, completes the HMAC handshake on the signaling socket, and reads labeled text from the media socket as it is produced.